Changing devices in Zoom is done with Add new device, Change device and Delete device, and assigning them with Assign a device to a user or commonarea, Assign a device to a group and Change device association. Two more APIs act on ZPA devices: Upgrade ZPA firmware or app, and Delete ZPA device by vendor and mac address. Together with List devices and Get device detail, these fall under one classic OAuth scope in the reference bundled with the partner-built Zoom plugin for Claude: `device:write:admin`.